`AGENT_ID` and `ENVIRONMENT_ID` hold the two IDs needed to start a session on the self-hosted Claude Managed Agents Docker Compose stack. The `ant` CLI fills each variable by listing resources and selecting one by name:

```bash
AGENT_ID=$(ant beta:agents list --format raw \
  --transform 'data.#(name=="Quickstart agent").id' --raw-output)
ENVIRONMENT_ID=$(ant beta:environments list --format raw \
  --transform 'data.#(name=="compose-sandbox").id' --raw-output)
```

"Quickstart agent" is the name set in the agent's Markdown file. The stack itself names its environment `compose-sandbox`.